An investor researching security software companies wants to know whether an AI feature has swayed any buying decisions, and what buyers said about it.

Vanta's Claude case study presents its Claude-powered remediation instructions, the generated directions for fixing failed compliance tests, as a competitive differentiator. Customers described the instructions as "the bees knees". One reported, "Vanta's remediation instructions are significantly more intuitive, so it's a no-brainer to choose them as the market leader." Another tied the feature directly to its purchase: "We selected Vanta over competitors because their generated remediation instructions are a huge timesaver and an invaluable tool for our team." These are customer statements quoted in the case study. It explains the appeal as less time spent on manual research and trial-and-error remediation.